Running a one-person staffing agency, Elena watches for companies that are hiring and then tries to work out who at those companies is connected to each opening. She wants to know if a Claude plugin can deal with both openings and people.

Sumble, a plugin in the Claude marketplace, offers a group of tools for each. Its job tools are FindJobs, GetJobDescription and FindRelatedPeopleToJob. Its people tools are FindPeople, EnrichPerson and FindRelatedPeopleToPerson. Sumble's listing says it shows what roles an organization is hiring for and who works there, tracks hiring signals from job postings, and enriches contacts with email addresses. For Elena's question of linking an opening to people, FindRelatedPeopleToJob is the tool whose name joins the two, and FindRelatedPeopleToPerson is its counterpart among the people tools.